When an organization wants its members' new Claude conversations to open on a particular model, either company-wide or varying by custom role, the feature to use is the default model, available on Enterprise plans. Changing it requires being a Primary Owner, an Owner, or a member holding a custom role with the Identity & Access permission. Those people find the options under Organization settings > Models.